**Async tools and thread status**

Async tools in Claude Managed Agents (beta) add no status, stop reason or event type. What they change is the points at which a thread's status changes. A thread stays `running` while the agent responds, a script computes, or the server runs a call, and this holds even when another call waits on the developer. The session goes idle only when no thread is `running`.